**Q: I'm fine with a command that auto mode blocked in Claude Code, but I don't want Claude jumping on it the second I close the dialog. Is there a way to okay it for later?**

There is. In the terminal, run `/permissions`, open the **Recently blocked** tab, which holds actions that auto mode's classifier stopped, and press `Enter` on the action's row instead of `r`. Then press `Esc`. The row leaves the tab, and Claude may retry the action after your next message, once Claude finishes.

One exception applies: if you also pressed `r` on a different row in the same visit, the row you approved with `Enter` stays on the tab and Claude isn't told about that action.